"What We Received" and "What Happens Next" are the first two numbered parts of the "What to Expect" template in the prospect-intake skill of Anthropic's Claude for Financial Advisors plugin. The first is a placeholder that calls for a plain-English list of the files and accounts reviewed, with the example "your 401(k) statement and brokerage account export." The second holds a ready-written sentence addressed to the prospect: "We are now preparing your full proposal from the information you provided."